**Which `mcp-server-dev` skill comes first**

A new Model Context Protocol (MCP) server needs a deployment model and a tool-design pattern, and both depend on the use case. In the `mcp-server-dev` plugin, a set of agent skills that guide AI coding assistants through MCP development, one skill asks about the use case, makes those two choices and passes work on to the specialized skills. That starting skill is `build-mcp-server`.